**Ninety minutes between calls. Will `ttl: "1h"` at least get me partway?**

No. With a start-to-start gap of 90 minutes between Claude API requests that share a cached prefix, a 1-hour prompt cache entry has expired before the next call arrives, just as a 5-minute entry has. For gaps over an hour, neither TTL helps directly, and the 1-hour option still charges its 2x write price.

You have two choices. One is cache pre-warming: re-warm the cache on a schedule so that an entry exists when the real request comes. The other is to accept the cold miss, meaning that the request finds no cached entry to read.